Assigning @claude to an issue with the Claude Code GitHub Action (anthropics/claude-code-action) depends on the kind of repository. In a public repository, the assignment should work without trouble, according to the action's FAQ. A private organization repository is different: it only lets you assign users who belong to your own organization, and Claude is not one of them. The FAQ's answer for that case is to make a custom user.